**Q: My TRES Asset Balances export has rows with zero balance but a cost basis. What are those, and what else does Claude check?**

A: Those are fully disposed assets still showing in the ledger, according to the playbook of the TRES Finance plugin's `tres-report-analyzer` skill. One checklist covers Asset Balances, Historical Balance Format and Asset Balances V2. From the pivot tabs (By Asset, By Wallet, By Platform and others), Claude reports total portfolio fiat value and the top 10 holdings. From `raw_data`, it reports negative balances, unverified tokens (Is Verified = False), entries with missing prices (fiat value 0 but token amount above 0), Reconciled versus Not Reconciled counts, and total unrealized gains or losses.